Twenty is the default page size in the Transactions tab of the TRES Finance ledger, so a link that keeps it carries no size parameter. A link that opens on the first page likewise leaves out the page number. When other values are wanted, they are given as integers in `pageSize` and `page`. The rule of dropping `20` and `1` is part of tres-ledger-link, the URL-building skill in the TRES Finance plugin for Claude Code.